After porting his bundled file tool from JavaScript to Python, a developer changed one label in the descriptor from `node` to `python` and expected the server to start with Python. He wants to know whether that label decides what gets launched.

It does not. In the `manifest.json` of an MCPB bundle (a local MCP server packaged with its runtime), `server.type` accepts `node`, `python` or `binary`, but the `build-mcpb` skill in Anthropic's mcp-server-dev plugin calls it informational. The actual launch comes from `server.mcp_config`:

```json
"server": {
  "type": "node",
  "entry_point": "server/index.js",
  "mcp_config": {
    "command": "node",
    "args": ["${__dirname}/server/index.js"]
  }
}
```

Because `mcp_config` holds the literal command and arguments to spawn, he has to update `command` and `args` there as well.